**A unified label that remains after switching back**

After a Claude Team organization turns off the new unified Claude experience, which combines chat and Cowork, fresh activity shows up on the Chat and Cowork lines again. Activity from the period when the experience was in use is not refiled under those lines. An admin reading reports that cover that period still sees it labeled Chat and Cowork unified, even though the experience is no longer on.